A spreadsheet at a bike-share company has one column headed "Date". The developer exporting records of Anthropic staff handling content from its Claude API rider assistant finds two times on every record and must pick one.

Access Transparency events on the Compliance API Activity Feed carry both fields, as in this excerpt:

```json
{
  "type": "anthropic_access",
  "created_at": "2026-06-08T17:12:09.812446Z",
  "accessed_at": "2026-06-08T17:12:06.478035Z"
}
```

`accessed_at` answers "when did it happen?" On an `anthropic_access` event, it is the time of the human access. On a `cmek_preserve` event, which records content kept beyond the standard retention window, it is the time of preservation. `created_at` answers "when did Anthropic record it?" The event usually appears in the feed shortly after `created_at`, although it can lag by up to 2 business days.

For a column about when the action occurred, she uses `accessed_at` and keeps `created_at` in a second column.